"Convert all 900 recipes to metric and flag any odd quantities" is the whole instruction that a cooking site's developer wants to give an agent, but it isn't obvious what shape that sentence should take on the wire. With Claude Managed Agents (beta), an agent that has dynamic workflows can start a workflow run for work with many pieces, and the request that gets it going is one `user.message` event. The text sits in a `text` block inside `content`, and the event goes in the `events` list. In TypeScript:

```typescript
const task = "Convert all 900 recipes to metric and flag any odd quantities";
const stream = await client.beta.sessions.events.stream(session.id);
await client.beta.sessions.events.send(session.id, {
  events: [{ type: "user.message", content: [{ type: "text", text: task }] }],
});
```

The event stream is already open by the time the message is posted, and the client reads it next.